# How to start a TypeScript MCP server project

These steps prepare the weather server from the Model Context Protocol (MCP) TypeScript quickstart. An MCP server offers capabilities such as tools to a host application. This one exposes `get_alerts` and `get_forecast` and connects to Claude for Desktop. You should already be familiar with TypeScript and with LLMs like Claude.

**1. Check the requirements.** You need Node.js 24 or higher and version 2.0.0 or higher of the TypeScript MCP SDK. Node.js and npm can be downloaded from nodejs.org. Confirm the installation:

```bash
node --version
npm --version
```

**2. Create the project.** On macOS or Linux, run the commands below. The server package and `zod` are regular dependencies, while `@types/node` and `typescript` are installed with `-D` as dev dependencies.

```bash
mkdir weather
cd weather
npm init -y
npm install @modelcontextprotocol/server zod
npm install -D @types/node typescript
mkdir src
touch src/index.ts
```

In Windows PowerShell, the npm commands and `cd weather` stay the same. Use `md weather`, `md src` and `new-item src\index.ts` in place of the `mkdir` and `touch` lines.

**3. Edit `package.json`.** Add the module type, a `bin` entry, a build script and a `files` list:

```json
{
  "type": "module",
  "bin": {
    "weather": "./build/index.js"
  },
  "scripts": {
    "build": "tsc && node -e \"require('fs').chmodSync('build/index.js', '755')\""
  },
  "files": ["build"]
}
```

The `build` script works in two stages. It compiles with `tsc` first, and it then sets mode 755 on `build/index.js`, the same file that the `weather` entry under `bin` points to.

With these steps done, the project still needs a `tsconfig.json` in its root and the server code in `src/index.ts`.